**Enterprise Admin API key**

An Enterprise Admin API key is the credential that a Claude Enterprise (claude.ai) organization uses to authenticate to the Admin API, Anthropic's interface for administering an organization programmatically. It is created in claude.ai. For Enterprise organizations it takes the place of the Console Admin API key, which belongs to Claude Console organizations. Endpoints it is used with include members, invites, and organization info at `/v1/organizations/me`.